A TTL walk needs only logged request timestamps to estimate the hit rate of the Claude API prompt cache. TTL is the cache entry's time to live. Order the timestamps, then score a hit each time the gap since the preceding request is at most the TTL. The preceding request is the reference point because a cache read refreshes the entry. In Python, with timestamps and TTL in the same unit:

```python
ts = sorted(timestamps)
hits = sum(1 for prev, cur in zip(ts, ts[1:]) if cur - prev <= ttl)
```